Sofia, a data analyst, works in a dozen repositories but has set up her Claude Code plugin in only two. She wants the plugin's automation to stay out of the way in the other ten.

A hook, the event-driven script in a Claude Code plugin, can read the plugin's settings file at `.claude/<plugin-name>.local.md`. The example in the plugin-dev toolkit's plugin-settings skill starts by checking whether that file exists:

```bash
# Check if plugin is configured
if [[ ! -f ".claude/my-plugin.local.md" ]]; then
  exit 0  # Not configured, skip hook
fi
```

The test `[[ ! -f ".claude/my-plugin.local.md" ]]` is true when the file is missing. A missing file means that the plugin is not configured, so the script runs `exit 0` and skips the hook. Sofia places this check at the top of her script, and the rest runs only where the settings file is present.